An IT coordinator at a language school keeps a record of every add-on that staff connect to Claude. A tutor has asked for one that builds quiz games, and the coordinator needs to write down exactly which tools it brings with it.

The add-on is the Kahoot! plugin for Claude, and its listing in the Claude marketplace shows five tools:

```
create_or_update_kahoot
get_kahoot
get_kahoot_editor_url
get_workspaces
preview_kahoot
```

A kahoot is the ready-to-play multiple-choice activity that the plugin's listing says AI generates from a PDF, pasted meeting notes, or a described idea. The listing gives the tools by name only. Three of the names begin with `get_`, one begins with `preview_`, and one name, `create_or_update_kahoot`, covers both creating and updating. The coordinator can copy these five identifiers into the record as written.